**Q: When does the clock start for responding to an Anthropic compliance review case? I've been counting from the last-updated timestamp.**

Count from `created_at` instead. On a case returned by the Claude API's beta List Review Cases endpoint (`GET /v1/compliance/review/cases`), `created_at` records when Anthropic sent the case, and the time you have to respond starts at that moment.

`updated_at` answers a different question, namely when the case last changed. It changes on three events: when Anthropic sends the case, when the case closes, and when Anthropic sends a notice about the case. A later notice moves `updated_at` forward, so it isn't the starting point of your response time. Its use is in finding changes, for example with the `updated_at[gte]` filter during a sync. Both fields are date-time strings.